**Q: My prompts are simple lookups. Where's the switch to disable thinking on Claude Fable 5.2?**

There isn't one. Claude Fable 5.2 (`claude-fable-5-2`) runs with adaptive thinking always on, and it can't be turned off. Adaptive thinking means the model itself decides how much to think, steered by the effort parameter.

It is also the only thinking mode this model has. If you remember extended thinking, where you set `budget_tokens` by hand, that manual mode belongs to earlier models and isn't an option on Claude Fable 5.2. For your lookups, adjust the effort parameter, which controls how deeply the model thinks. Its default for Claude Fable 5.2 on the Claude API is `high`.